A user who wants Claude to "always bold column headers" or "format numbers with thousand separators" in each Excel conversation can state that preference once. The same goes for a currency or locale preference, or for background about a workflow that keeps recurring. In Claude for Excel (Pro, Max, Team, and Enterprise plans), the place for these is the Instructions field, reached through Settings in the add-in sidebar. What is entered there stays with Excel: PowerPoint and Word have their own separate Instructions.